Two secrets, both for GitHub, sit in the config of a veterinary scheduling product, and the developer wiring up its maintenance agent in Java cannot tell whether they go in the same place.

Claude Managed Agents keeps them in different spots on the session request. A vault is a store of credentials; for GitHub integration it holds the GitHub MCP credential, and it is attached with `.addVaultId(vault.id())` on `SessionCreateParams.builder()`. The mounted repository is a separate session resource, and it carries its own `authorizationToken`.

```java
var session = client.beta().sessions().create(SessionCreateParams.builder()
    .agent(agent.id())
    .environmentId(environment.id())
    .asyncTools(BetaManagedAgentsSessionAsyncToolsEnabledParams.builder().build())
    .addVaultId(vault.id()) // GitHub MCP credential
    .addResource(BetaManagedAgentsGitHubRepositoryResourceParams.builder()
        .url("https://github.com/org/repo")
        .mountPath("/workspace/repo")
        .authorizationToken("ghp_your_github_token") // repository token
        .build())
    .build());
```

So the MCP credential reaches the session by vault ID, while the repository token is written directly on the resource. The vault itself is created beforehand with `client.beta().vaults().create(...)`, in the SDK's beta namespace.